# A conversation about one line of startup code

Two developers are planning an application's move to `anthropic` Python SDK 1.x, which replaces `httpx` with its maintained fork, `httpx2`.

**Mira:** We have `httpx` imports in a dozen modules. Do I touch them all?

**Devan:** There are two routes. You can edit imports so that every object handed to the SDK comes from `httpx2`. Or you can call `httpx2.alias_httpx()` once, and for the whole process `httpx` resolves to `httpx2` and `httpcore` to `httpcore2`, with no further import edits.

**Mira:** What tips the choice?

**Devan:** Sharing and patching. An application should alias if the SDK and its other `httpx` code share clients, transports or exception types, or if it relies on tracing, APM or HTTP-mocking tools that patch `httpx`. We share a transport and run Sentry's `httpx` integration, so both apply.

**Mira:** For Sentry, couldn't we look for some `*-httpx2` package?

**Devan:** That isn't the recommended remedy; the alias is. And you would have to verify that such a name is a real, populated release before adding it as a dependency.

**Mira:** Where does the call go?

**Devan:** Above everything else in the entry point:

```python
import httpx2

httpx2.alias_httpx()

import httpx
```

After those lines, `httpx.Client is httpx2.Client`. If anything imported `httpx` or `httpcore` first, the call raises `RuntimeError`.

**Mira:** And if it gets called twice?

**Devan:** The second call does nothing.

**Mira:** Our shared helper package also wraps the SDK. Should it alias on import, to save its users the trouble?

**Devan:** No. The alias is for applications only. A library never adds it to its import path on its users' behalf, so in the helper package we edit the imports.